Anthropic's sales team is the contact for two kinds of Claude API needs: custom rate limits and committed capacity. A customer who wants either should get in touch with sales. This route is distinct from the request for higher limits in the Claude Console, which a customer can make once they are using at least 50% of their current limits.